**Q: I'm new to this, so bear with me. My Rivet app is going to receive webhook requests from Zoom, and I gather there's some secret for checking them. What is the variable called, and where do I get the value?**

The key is `RIVET_WEBHOOK_SECRET_TOKEN`. The Rivet SDK reference in the partner-built Zoom plugin for Claude describes it as the secret used to verify webhook requests and lists it as required for receiver flows, so it applies to an app like yours.

Its value is the Secret Token for your app. Look for it in the Zoom App Marketplace on the Feature / Event Subscriptions / Access page, then copy it into your `.env` file:

```env
RIVET_WEBHOOK_SECRET_TOKEN="..."
```